Everything on Hana's to-do list feels urgent. She is a first-time founder of a fast-growing event-planning startup and cannot tell which tasks really need her. Anthropic's Founder's Playbook, a guide to building an AI-native startup, says founders at the Scale stage can use Claude, Claude Code and Claude Cowork to keep scaling the same way they built. It advises starting the stage with a clear view of where time and attention are most needed. The method is to use Claude to build a list of the things only the founder should be doing at this stage. That list could include product narrative decisions, board relationships, enterprise deals and founder-to-founder conversations. Anything not on the list is a candidate for delegation or for Claude Cowork automation, which gives Hana a rule for sorting the rest.